# Briefing for the reviewing attorney: reading an aia-generation draft

**Subject:** AI impact assessments drafted with the `aia-generation` skill of `ai-governance-legal`, a plugin in Anthropic's claude-for-legal repository.

**Tags show where each citation came from.** `[Westlaw]`, `[EUR-Lex]`, `[regulator site]` or an MCP tool name means a tool retrieved it. `[web search — verify]` marks a web result, and `[user provided]` marks something the user supplied. The skill forbids stripping or collapsing tags, on the reasoning that "a reader who verifies everything verifies nothing."

**Lower priority does not mean exempt.** `[settled]` identifies model-knowledge references that are stable, well known and unlikely to have changed, for instance GDPR Art. 22 as a concept, or the fact that Regulation (EU) 2024/1689 is the EU AI Act. These still need verifying before certification, after the riskier items.

**EU AI Act article numbers need the Official Journal.** The skill warns that the numbering shifted during consolidation. Every pinpoint cite to the Act, meaning a cite to a specific numbered provision, should be checked against the Official Journal text.

**Accepting weaker sources is a lawyer's call.** When the research tool's coverage is thin, Claude is told to state how many results came back and offer four paths: a broader query, another research tool, a web search, or flagging the point as unverified and stopping. Web results should be checked against the issuing authority before reliance.

**Drafts for non-lawyers end with a list addressed to counsel.** Its heading is "Things I'm not certain about — ask your attorney to confirm before relying on this:". Under it, each uncertain assertion is recorded with what Claude said, what it is unsure of, and why the point matters to the assessment.